Some Claude-powered apps are not scored on their prompt directly. The prompt first generates something (a retrieval index, a synthesized corpus, a memory store), and the eval grades reads made against the result. Because that generating step is stochastic, two runs of an identical prompt can yield artifacts that score differently, sometimes by more than the scoring noise. Anyone hill-climbing such a flow, meaning repeatedly editing the app to move an eval metric, is dealing with what is called build variance.